A leaked Console Admin API key can leave lasting access behind if **Allow API keys to perform sensitive actions** was on in the Claude Console at the time. That setting lets API keys perform sensitive Admin API requests, including inviting an admin. Someone who finds the key could invite themselves to the organization with the admin role. Deleting the key afterward takes away that credential, but it doesn't remove the person, who stays in the organization as an admin.